Olu is on call for a ticketing website. Errors pile up in Sentry, and his habit is to open each one in the browser, copy the details into Claude Code and ask what went wrong. He wants Claude to find the logged bugs without him acting as courier.

The server for this job is `sentry-mcp`. It is an MCP server, a program that connects Claude Code to an outside service through the Model Context Protocol, and it lets Claude automatically discover and fix bugs logged in Sentry. Claude Code already contains the MCP client, so Olu registers the server from the command line, filling in a name and the command that starts it:

```bash
claude mcp add [server-name] [command-to-start-server]
```

After registration, Claude Code connects to the server automatically on startup, and Claude can fetch production error details from Sentry.